Calling `client.beta.organization.spend_limits.set` in the Python SDK (beta) writes a spend limit override for one Claude Enterprise member. Because `amount` is a string in cents for a USD organization, `"75000"` equals $750.00. The method returns a `spend_limit` object carrying `id` (for example `spl_01RsTuVwXyZaBcDeFgHiJk`), `created_at`, `updated_at`, `scope`, `amount`, `currency`, and `period`, which is `"monthly"`. The Enterprise Admin API key needs the `write:spend_limits` scope.

```python
client = anthropic.Anthropic()

spend_limit = client.beta.organization.spend_limits.set(
    scope={"type": "user", "user_id": "user_01AbCdEfGh"}, amount="75000"
)

print(f"id: {spend_limit.id}")
print(f"amount: {spend_limit.amount}")
```